**Q: Uploaded the Claude for Word manifest yesterday, clicked Deploy, and users still see nothing. Failed deployment?**

Not necessarily, since one day is inside the normal window. When Claude for Word is deployed with the custom manifest XML file through the Microsoft 365 Admin Center, the add-in can take up to 72 hours to appear for the users you assigned. Those users may also have to restart the Office app before it shows.

Tell them to look at the Home ribbon in Word, which is where Claude appears after a manifest deployment. The first time they use it, they sign in with their Claude credentials.